`ANTHROPIC_API_KEY` and `ANTHROPIC_AUTH_TOKEN` rank above Workload Identity Federation when the Anthropic SDK chooses credentials from the environment. With either one set, the SDK uses it and does not federate. To have the SDK exchange an identity provider's JWT instead, remove whichever is present:

```bash
unset ANTHROPIC_API_KEY
unset ANTHROPIC_AUTH_TOKEN
```